Medgate's engineering team was under mounting pressure before it piloted Claude Code. The telemedicine provider's feature backlog kept growing while regulatory requirements kept evolving. Stefan Vogel, Head of Product Development, described the situation in Anthropic's case study: "Our development cycles were becoming bottlenecks to healthcare innovation. We needed to deliver faster while ensuring our existing systems remained bulletproof."